**Q: We archived an old tunnel certificate a while back, and now it doesn't show up when I list certificates through the Anthropic Terraform provider. I think archived ones are hidden unless I ask for them. Have I got that right?**

You have. The `anthropic_beta_tunnel_certificates` data source has an optional boolean argument, `include_archived`, that controls whether archived certificates appear in the results. It defaults to false, so a configuration that omits it leaves archived certificates out. Set it to true to include them:

```hcl
data "anthropic_beta_tunnel_certificates" "with_archived" {
  tunnel_id        = "tnl_..."
  include_archived = true
}
```

An archived certificate in the `items` list carries a timestamp in `archived_at`, while one that is still in the trusted set has null there.